The Agent SDK monthly credit drains first: Claude Agent SDK usage on a Claude plan draws from it before any other source. Eligible Pro, Max, Team, and Enterprise users can claim the credit starting June 15, 2026. Only after it runs out does further Agent SDK usage move to usage credits, and that happens only if the user has enabled them.